The effect that a latency change shows on one Claude model cannot be taken as measured for a different model, where it is only an estimate. For that reason, each set of changes is rerun on each model x effort x thinking configuration still in contention after the sweep, and the outcomes are collected in one table. A measured latency search, which weighs many changes to a Claude API workload on an eval, calls these sets combinations and tries them on its best configurations.